The `tools.agent_toolset_20260401.configs.web_fetch` block configures the web fetch tool in `anthropic_beta_bedrock_agent`, a resource of the Anthropic Terraform provider that represents a Managed Agents agent on Amazon Bedrock. It has six attributes, and all of them are optional: `allowed_domains`, `blocked_domains`, `enabled`, `max_content_tokens`, `permission_policy` and `url_sources`. The two domain lists cannot be combined with each other.

```terraform
tools = [{
  agent_toolset_20260401 = {
    configs = [{
      web_fetch = {
        enabled           = true
        allowed_domains   = ["docs.example.com"]
        permission_policy = { always_ask = {} }
      }
    }]
  }
}]
```